**Delegating control of plugin publishing rules on Claude Enterprise**

Someone who isn't an Owner can still adjust how members publish plugins and skills, provided the Claude organization is on an Enterprise plan and that person's custom role includes managing the organization's libraries. On a Team plan, the change falls to Owners and Primary Owners, who also hold this power on Enterprise. The control these people edit is **Publishing**, located under **Policy** in **Organization settings**.